**My manager asked for a quick price ranking of Fable 5.2, Opus 5.6, Sonnet 5.6 and Haiku 5.5. Do the cheaper ones have tighter token limits?**

Here are the base prices per million tokens, from most to least expensive:

| Model | Input | Output |
| :---- | :---- | :---- |
| Claude Fable 5.2 | $8 | $40 |
| Claude Opus 5.6 | $4 | $20 |
| Claude Sonnet 5.6 | $2 | $10 |
| Claude Haiku 5.5 | From $0.10 | From $0.50 |

Fable 5.2 costs twice as much as Opus 5.6 and four times as much as Sonnet 5.6. The Haiku 5.5 figures are "from" prices, so treat them as starting rates.

The limits don't shrink with the price. Each of the four models offers a 1M-token context window and 128K tokens of maximum output on the synchronous Messages API.